# Five Mistaken Beliefs About Preserved Thinking

On Claude API models with preserved thinking, such as Claude Fable 5.2, each `thinking` block's `signature` records the `system` prompt, the `tools` and the messages before it. An edit to any of these drops the later reasoning or fails the request. These beliefs lead to avoidable failures.

**"Deferring a tool hides it until I'm ready."** This is false when the tool search tool is in the request, because search can find and call a tool marked `defer_loading: true`. Leave the tool out of `tools` until it is usable, then append it deferred and announce it with a `tool_addition` block (beta `mid-conversation-tool-changes-2026-07-01`).

**"Deferring every tool is the cautious default."** A request whose tools are all deferred can get a 400. If tools might ever be used, include at least one non-deferred tool from the first request.

**"If a system message is accepted here, a tool change is too."** Directly after a paused assistant turn ending in a server-tool result, a text-only `role: "system"` message is accepted, but one carrying a tool change returns a 400. Resume the paused turn first, since a tool change has to follow a user message such as the `tool_result` turn.

**"A fix can't break anything."** Cleaning up `system`, `tools` or the opening message is itself an edit. With some exceptions, conversations already under way continue with the versions from their last successful request.

**"Anything Claude should read can go in a user message."** A file the user expects Claude to follow can go there. Text the user wouldn't expect Claude to trust, such as stored memory or a file that other people can edit, goes only in a `tool_result`.